Nadia administers a support agent that reaches a ticket system through an MCP server named `tickets`. She wants a button that restores the connection and a switch that turns the integration off. A server with the same name also appears in the project's `.mcp.json`.

In the TypeScript Agent SDK, the `Query` object covers both controls.

```typescript
await q.reconnectMcpServer("tickets");
await q.toggleMcpServer("tickets", false);
```

`reconnectMcpServer(serverName)` reconnects a server by name. `toggleMcpServer(serverName, enabled)` enables or disables one, and disabling disconnects the server and removes its tools. The Claude Code version that toggling needs depends on the kind of server.

When a name also matches an entry in a settings file such as `.mcp.json` or `~/.claude.json`, both methods act on the server configured through `mcpServers` or `setMcpServers()`, not the settings-file entry. That resolution order requires Claude Code v2.1.257 or later.